**Q: My Claude Code hook returns `permissionDecision` as a top-level key. It parses, nothing complains, nothing happens. If the format were wrong I'd get an error, wouldn't I?**

Not in this case. Both `permissionDecision` and `additionalContext` belong inside the `hookSpecificOutput` object of the hook's JSON output. When either one is returned at the top level, the JSON still parses, and Claude Code ignores the misplaced field without reporting any error. That is why your decision has no effect and the transcript looks clean. Move the field into `hookSpecificOutput`. To confirm the diagnosis first, start with `claude --debug` and search the debug log for `Hook JSON output had unrecognized keys`.